`client.Messages.Batches.Create` creates a message batch in the Anthropic C# SDK for the Claude Message Batches API. The method is awaited and takes a `BatchCreateParams` object, whose `Requests` property holds the individual requests that make up the batch. The returned batch has an `ID` that later calls use.

```csharp
var batch = await client.Messages.Batches.Create(new BatchCreateParams
{
    Requests =
    [
        new()
        {
            CustomID = "req-1",
            Params = new()
            {
                Model = "claude-opus-5-6",
                MaxTokens = 1024,
                Messages = [new UserMessageParam { Content = "Hello" }],
            },
        },
    ],
});
```